**Q: New estimator here. Before the final release, where else do I have to sign off in Claude for Manufacturing's quoting chain? We run a lot of repeat parts, so I'm hoping those skip some of it.**

The quote-build skill lists three gates in Chain 1, the plugin's quoting sequence, ahead of the release gate at step 11. At Gate 1, step 4, the estimator sends the open questions. At Gate 2, step 5, the estimator confirms the bid/no-bid decision. At Gate 3, step 8, the estimator confirms the design, the tolerance reading and the operation list.

Repeat parts get no exemption from Gate 3. In Chain 1, no line is priced unless that gate has been passed or an override has been recorded, and the skill names repeat parts as included in that rule.